A developer who wants to know how completely a Model Context Protocol (MCP) SDK is supported can look up its current rating on the MCP SDKs page. The rating is one of three values: Fully Supported (Tier 1), Commitment to Full Support (Tier 2) or Experimental (Tier 3). This classification is the MCP SDK tier system. The SDK Working Group runs it, the Specification Enhancement Proposal SEP-1730 adopted it, and a Process SEP is the route for changing it.